**Q: We pay for Claude through a cloud marketplace. That shouldn't matter for Linked billing since customers are the ones paying, right?**

It does matter. Linked billing (in beta on the Claude API) lets customers pay for Claude usage in your product through their own Claude organization, but it has a requirement for your organization too: Anthropic must bill you directly for your API usage.

Two payment arrangements qualify, prepaid credits and invoiced billing. If your organization's charges run through a cloud marketplace, it can't bill customers with Linked billing. Confirm how your organization pays Anthropic before you start creating the OAuth app in the Claude Console.